# Troubleshooting: Claude Tag still works after an uninstall on Enterprise Grid

**Symptom.** An admin uninstalled Claude Tag, the Claude app for Slack, from one workspace in a Slack Enterprise Grid, yet Claude still answers there.

**Cause.** Two installations can cover one workspace: its own, and an org-wide installation for the Grid. Uninstalling from an individual workspace where the app was installed normally has Anthropic delete that workspace's Claude data along with the app's installation credential. When the Grid is connected to Claude and the org-wide installation includes the workspace too, Claude carries on working, and the data might not be deleted.

**Getting the intended result.** Order matters, so decide before uninstalling.

- To have the data deleted, ask a Slack Org Owner or Org Admin to take the workspace out of the org-wide installation, and uninstall afterward.
- To keep the data, leave the workspace's own installation where it is.

**Related surprises**

*Members are still linked after a disconnect.* Disconnecting a workspace at `claude.ai/admin-settings/claude-tag` makes Anthropic delete its sessions and transcripts, memory, routines and artifacts, scopes (the places that carry their own Claude settings, such as channels), and members' account links. On Enterprise Grid, the account links survive for as long as the Grid itself, or another workspace in it, is connected to your Claude organization.

*The app is still in Slack after a disconnect.* This is expected. Disconnecting doesn't uninstall anything, which lets a workspace admin pair again.

*Bundles are still listed.* A bundle holds credentials and belongs to the Claude organization, not to any Slack workspace. Uninstalling or disconnecting drops only the places where the bundle applied inside that workspace.